**Porting session setup from a Java service to PHP and Go. What's the sandbox field called in each SDK for Claude Managed Agents on Amazon Bedrock? The capitalization keeps tripping me up.**

The base name is `environment_id`, and some SDKs spell it differently:

| SDK | Field |
| --- | --- |
| Java | `environmentId` |
| PHP | `environmentID` |
| C# | `EnvironmentID` |
| Go | `EnvironmentID` |

Java and PHP differ only in the last letter, and C# and Go also capitalize the first one.

In every language, you set this field when you create a session, and its value is the Amazon Resource Name (ARN) of the sandbox where the tools run. That is an AgentCore Runtime or endpoint ARN for your AWS account, or your Amazon Bedrock project's self-hosted environment ARN for your own machine. The service is in beta on Amazon Bedrock.